A moving company's quote assistant on Claude Mythos 5.2 is getting a new JSON serializer that sorts keys and strips whitespace. The same release adds prompt caching markers to older messages. A reviewer blocks the change, worried that chats already in progress will break.

Neither edit affects the prefix check, which the Claude API runs on thinking blocks sent back to confirm that `system`, `tools` and earlier messages are unchanged. The API compares parsed JSON, not its text, so formatting and key order are ignored. `cache_control` markers are ignored too: they say where to cache and aren't content that Claude reads.

The review should look at content instead. One reworded word in a tool description counts as a change, and so does editing, inserting, moving or deleting an earlier message. On Claude Mythos 5.2, that kind of change gives a 400 error when `prefix_mismatch_behavior` is unset.